An organization that needs to remove a Claude project for compliance purposes can do so through Anthropic's Compliance API, as long as no chats are attached to that project. The operation is called Delete project. It uses the HTTP `DELETE` method on the path `/v1/compliance/apps/projects/{project_id}`, where the placeholder is replaced with the ID of the project being removed. A project that still has chats gets a 409 response.